**Q: Other EFS pages show paths under `<organization ID>/`, so that's what I told our customer to use for reviewer access in their Cloud Storage bucket. Correct?**

Not for a bucket that your customer holds. In a customer's own Google Cloud Storage bucket with Enterprise Frontier Safeguards (EFS, in beta on Claude Platform), folders sit one level deeper:

```
<organization ID>/<user profile ID>/
```

That prefix replaces `<organization ID>/` in three places: the access that the customer grants reviewers, `safeguards-data/slab/`, and `review-responses/`. The last folder is where Anthropic reads the customer's responses to Safety Cases. Send your customer the corrected prefix so that their grants and responses use it.